**One place for the Office add-in's settings**

Tomás already manages Claude Desktop for a hospital supply company from the Enterprise Admin Console. Staff now use Claude in Excel and Outlook too, and he wants to know where to decide which apps and skills they get.

The Office Agents page is the place. On claude.ai, an Owner or Primary Owner switches to the organization and opens Organization settings, Products, Office Agents. That page controls Office apps, features, document access policies, and skills for Claude for Microsoft 365, for members who sign in to the organization from the add-in.

The add-in also draws on three other console settings: the model list, the OpenTelemetry collector, and some of the MCP servers, namely those whose settings meet the add-in's conditions. Tomás has to confirm that the collector and those servers allow CORS.